When a clinical lead spots a recurring mistake in a software tool, she usually expects to file a ticket and wait for a release. She asks whether Carta Healthcare's Lighthouse, a platform for answering clinical registry questions from medical records, works the same way. Anthropic's case study says clinical experts can improve it directly, because the system is built around Claude's ability to understand natural language. When abstractors, the people who review charts for registries, notice an issue, the team adjusts prompts rather than rewriting code. Those changes can be tested in production the same day. This keeps the people who understand clinical nuance in control of how the system behaves.